A team building an invoice-reading tool on the Claude API is tuning its prompt against a fixed eval. When a reviewer opens a failing case, all she finds is the name `case_3.pdf`, so she cannot tell whether the answer was wrong or the scan was unreadable.

The Claude API eval hill-climbing workflow (`/claude-api hillclimb`, a loop of running an eval, reading failures, changing something and rerunning) treats this as a gap to close. Whenever a flow consumes or produces visual or structured artifacts, a human reviewer should be able to see them. That covers input images or PDFs, computer-use screenshots, generated HTML, SVG or plots, and files the model wrote.

The full report viewer renders these in its Transcripts tab through prebuilt slots. The eval runner only fills in `attachments` on result rows and trace turns. Without the full viewer, the reviewer opens the referenced path.